**Authorization server versus gateway versus OAuth 2.0 JWT bearer**

**Authorization server** is the console label for the Claude Tag connection meant for organizations that run an authorization server issuing tokens for their own APIs. Two neighboring options cover other setups. A gateway is the fit when your own service will verify Claude's identity token on every request. The OAuth 2.0 JWT bearer credential type is the fit when a vendor's API, Salesforce for example, gave you a private key to sign assertions with.